Pinning the Claude for Outlook pane keeps it open between emails, yet four actions can still stop Claude mid-task. They are pinning the pane while Claude is already working, opening a draft (a reply, forward, or new email), switching folders, and selecting an email whose sensitivity label is blocked or cannot be checked. The last one applies only if your organization blocks labels.